An advisor who keeps a tidy library on her analytics platform doesn't want entries appearing there that she can't account for. The portfolio-rebalance-review skill in the Claude for Financial Advisors plugin saves a portfolio only with her agreement, because the plugin has no tool that deletes one. Claude is told to ask plainly, with the blanks filled in: "Nothing is saved for [household] in your [platform] library, so to run its risk and stress-test analytics I need to save these holdings there as "[name]", and I can't delete it afterwards — OK to save it, or should I leave the analytics out?" The request states what would be saved, where, under what name, why, that it stays, and both answers including the no. It is kept short enough to answer at a glance. Announcing that a save is about to happen doesn't count as asking.